**PDF support as the route for .docx files with images**

PDF support in the Claude API provides built-in image parsing, which makes it the path for .docx files that contain images. The Messages API `document` block doesn't accept .docx, so the file is converted to PDF format first and then processed as a PDF on a model with PDF support. Taking this route also allows citations from the PDF document.